At a podcast network, two senior producers score the same model-written episode summary. One passes it and the other fails it. The task said only to write a good summary.

Anthropic's eval-audit-and-sweep skill, in the anthropics/cwc-workshops repository, tests for this problem under unambiguous success criteria. Claude reads three or four tasks with their expected answers and asks whether two independent domain experts, shown the same model output, would agree on pass vs. fail. When criteria admit reasonable disagreement, scores reflect grader opinion as much as model capability, so tasks whose pass condition is not crisply decidable get flagged. The skill's audit guide notes two ways to fail. An under-specified task has no clear success criterion, or leaves a required output, filename, format or target unstated. An over-specified task is effectively a step-by-step recipe that leaves nothing for the model to decide.